**How much to build on an event for finished comic pages**

A comic-lettering studio wants its pipeline to move on once an agent's page files are stored. The developer finds `session.files_synced`, which a self-hosted Claude Managed Agents server sends after copying a turn's outputs, and plans to reference it across many modules.

File events like this one are in preview and subject to change, which is a reason to keep the name in one place. They also require the `self-hosted-files-2026-12-09` beta in the `anthropic-beta` header. The SDK has no type for `session.files_synced`, so Python code passes event types as a plain list of strings:

```python
client = Anthropic()
session_id = os.environ["SESSION_ID"]
betas = ["managed-agents-2026-04-01", "self-hosted-files-2026-12-09"]
event_types: list = ["user.tool_result", "session.files_synced"]

events = client.beta.sessions.events.list(
    session_id, types=event_types, order="desc", limit=1, betas=betas
)
```

The event doesn't arrive for a turn that changed no outputs.